`helm upgrade` failed for a shipping-container tracking agent whose sandboxes send outbound traffic through a gateway. The Kubernetes deployment dates from release 0.15.0, has two sandbox values files, and neither says what the server's Services are called.

For self-hosted Claude Managed Agents first installed at 0.15.0 or earlier, every sandbox values file that sets `egress.mode: gateway` has to name the server's two Services. Otherwise `helm upgrade` fails. The right names follow `earlierNames` in the server values file, the setting that keeps the old `cma-onprem` object names. This team has `earlierNames: true`, so both of its gateway-mode files get:

```yaml
egress:
  gateway:
    serverService: cma-onprem
    serverEgressService: cma-onprem-egress
```

With `earlierNames: false`, the same two keys take `cma-server` and `cma-server-egress` instead.